**We embed Claude Code in our own platform on Amazon Bedrock and disabled experimental betas. Why do auto mode requests still include `safeguards`?**

Check whether your host platform sets `CLAUDE_CODE_PROVIDER_MANAGED_BY_HOST`. When it does, `CLAUDE_CODE_DISABLE_EXPERIMENTAL_BETAS` doesn't prevent auto mode sessions from asking the server for classifier review. This holds on Amazon Bedrock, Google Cloud's Agent Platform (formerly Vertex AI), Microsoft Foundry, and a Claude apps gateway, Anthropic's self-hosted gateway.

Asking for that review adds two things to the request: an `anthropic-beta` value and the `safeguards` request field you noticed. In this setup, both can appear even with experimental betas disabled.